**claude.ai is showing a notice that a skill someone shared with me is already on. I never enabled it. Bug? And how do I stop it?**

It isn't a bug if you're on an Enterprise plan. There, a skill that someone shares with you can arrive already turned on, and the notice in claude.ai exists to tell you that. If you don't want Claude to use it, open the skill and turn off the switch at the top of its page. If the page has no switch, turn the skill off from its menu. Shared skills aren't reviewed by Anthropic, so read its `SKILL.md` and files before using it.